**How can I tell which stage a workflow run is in right now? I'm on PHP and new to Claude Managed Agents.**

Watch two events on the session's stream, available when the agent has dynamic workflows turned on. `workflow_run.phase_started` fires as the run enters a phase, and `workflow_run.phase_ended` fires as it leaves one. The fields are:

| Field | PHP | Java | C#, Go |
| --- | --- | --- | --- |
| `workflow_run_id` | `workflowRunID` | `workflowRunId` | `WorkflowRunID` |
| `workflow_run_phase_id` | `workflowRunPhaseID` | `workflowRunPhaseId` | `WorkflowRunPhaseID` |
| `phase_started_id` | `phaseStartedID` | `phaseStartedId` | `PhaseStartedID` |

Both events include the first two rows, and the ended event adds `phase_started_id`. The phases declared for the run appear in `phases` on `workflow_run.created`. Managed Agents is a beta feature.